The advisor tool's `max_tokens` covers thinking as well as advice text, because it caps the advisor model's total output for each call from the executor model. This applies to the beta advisor tool in the Claude Messages API (header `advisor-tool-2026-03-01`). With the definition below, thinking and text share 1024 tokens, the minimum allowed. A call that hits the cap reports `stop_reason` as `"max_tokens"`; the typical value is `"end_turn"`.

```json
{
  "type": "advisor_20260301",
  "name": "advisor",
  "model": "claude-opus-4-8",
  "max_tokens": 1024
}
```